**Q: Should the most expensive Claude model at high effort be part of my cost-reduction search? It obviously won't win on price.**

Keep it out of the cost walk, but consider running it once as a declared quality probe. A cost walk across the model × effort grid never fires the expensive corner, so a migration that passes early never learns the quality ceiling. That number is usually wanted once.

The probe is a single cell, and you have two choices: the top tier at high effort (the grid's top-right cell), or the frontier tier that sits above the grid, at low effort. Run it outside the walk and mark it in your plan as a quality reference. On a tight budget you can skip it, leaving the ceiling unmeasured.